A regional theater company wants its twenty office staff on Claude Desktop with centrally hosted settings. Marguerite, the operations lead, worries that the project is blocked because the company has no system that lets staff use one company login across their apps.

It isn't blocked. In the Enterprise Admin Console, where Anthropic hosts an organization's Claude Desktop 3P configuration (the setup that routes model requests to the organization's own inference provider), single sign-on is recommended but optional. Without it, the people Marguerite invites sign in with their work email address.

Order matters if the company decides to use single sign-on. Marguerite should connect the identity provider, the service that manages staff logins, and set up single sign-on before she invites users, not afterward. Staff then sign in to Claude Desktop through that connection.